**Final result of an async tool call (Claude Messages API)**

A final result ends an async tool call, which is a call first answered with `status: "running"` and given its outcome later. Nothing more is sent for the call after that result. If the tool's job produces further output, the application drops it. For example, log lines that a test job emits after this block are discarded:

```json
{ "type": "tool_result", "tool_use_id": "toolu_01", "content": "Job 12 has finished." }
```